# Timeline of a User OAuth Sign-In for the Zoom Team Chat Demo

The partner-built Zoom plugin in the GitHub repository anthropics/knowledge-work-plugins contains a Team Chat preflight runbook. For its user demo, the page that exercises the user-type integration, the runbook advises against a manual copy/paste flow and lays out an in-app OAuth callback in five stages. Two Zoom addresses are given for OAuth: `https://zoom.us/oauth/authorize` is the authorize URL and `https://zoom.us/oauth/token` is the token URL.

**Stage 1, the click.** A UI button triggers the backend, which generates the authorize URL and includes a `state` value in it.

**Stage 2, consent.** The browser redirects to the Zoom consent page.

**Stage 3, the callback.** The app's callback validates `state` and exchanges the `code`. This exchange takes place server-side.

**Stage 4, storage.** The token is stored in the place where the UI expects to find it. The runbook lists a session, a database, or local storage for a demo.

**Stage 5, the return.** The user is redirected back to the user demo.

One failure in this sequence gets specific advice. Sometimes the callback returns and yet no token is present. The runbook then directs attention to two things: the validation of `state`, and the persistence path by which the token is saved. On this timeline those correspond to stages 3 and 4.